**Checkpointing and resume in Claude Managed Agents**

Checkpointing in Claude Managed Agents saves a session's sandbox, meaning its filesystem, installed packages and files, whenever the session goes idle. Sending a `user.message` resumes it. Sandbox state is kept for 30 days counted from when the sandbox was created, and activity does not extend that window. After the window ends, a resumed session starts from a fresh sandbox. Conversation history is different, as it is kept until deleted. Because of the limit, the agent should write anything that matters to outputs.